**People get nervous about AI anywhere near crisis work. What does RAINN's tech lead say to stakeholders who raise that?**

He treats the worry as legitimate. William Bondurant, CTO of RAINN (the Rape, Abuse & Incest National Network), named two overlapping concerns in a Q&A with Anthropic: headlines about AI causing layoffs or replacing people, and what he called "the documented and dire danger of using AI to replace humans in crisis intervention." He described both as very real. As the person building the infrastructure that makes human engagement possible, he said he keeps the framing on automation, not replacement. In his words, "The tech does more so the mission can have more human connection, not less."